A travel startup's developer first marked her tool list for reuse by editing the final tool definition in place. Weeks later a teammate reordered the tools, and the edited definition ended up in the middle of the list, still carrying the marker.

Her app uses prompt caching with Claude on Vertex AI, where tool schemas are cached by putting a `cache_control` field on the last tool. The recommended Python pattern copies the list and the last tool before adding that field:

```python
if tools:
    tools_clone = tools.copy()
    last_tool = tools_clone[-1].copy()
    last_tool["cache_control"] = {"type": "ephemeral"}
    tools_clone[-1] = last_tool
    params["tools"] = tools_clone
```

Both copies matter: one covers the list, the other the tool schema itself. The original definitions stay unmodified, which avoids the issues that reordering can cause, and the field lands on whichever tool is currently last.